**Drawing a card outline that follows Claude's theme**

A card inside an MCP App widget can get an outline that blends with the Claude conversation by taking its line width, line color and corner rounding from the host. Claude delivers those values as CSS custom properties in `hostContext.styles.variables`, and they are usable after the app has put them on `:root`. For rendering outside a host, the rule below falls back to a `0.5px` line and `8px` corners. Width comes from `--border-width-regular`, color from `--color-border-primary`, and rounding from `--border-radius-md`.

```css
.card {
  border: var(--border-width-regular, 0.5px) solid var(--color-border-primary);
  border-radius: var(--border-radius-md, 8px);
}
```